**Questions and answers about the Bedrock Edition of Anthropic's prompt engineering tutorial**

*Where is the Bedrock Edition, and what is it for?*
Anthropic's Prompt Engineering Interactive Tutorial - Bedrock Edition sits in the `prompt_engineering_interactive_tutorial/AmazonBedrock` folder of the anthropics/courses GitHub repository. The course aims to give learners a comprehensive, step-by-step understanding of engineering optimal prompts within Claude, and it does so using Bedrock.

*Is there an answer key?*
Yes. The tutorial's README links to one, and it is a Google Sheets spreadsheet.

*Was the answer key written specifically for Bedrock?*
No. The README explains: "While this answer key is structured for 1P API requests, the solutions are the same." A learner using the Bedrock Edition can therefore rely on its solutions even though the structure follows 1P API requests.

*Which Claude model does the tutorial use?*
It uses Claude 3 Haiku, which the README called "our smallest, fastest, and cheapest model".

*Was Claude 3 Haiku the most intelligent model the README mentioned?*
It was not. According to the README, Anthropic had two other models at the time, Claude 3 Sonnet and Claude 3 Opus. Both were described as more intelligent than Haiku, and Opus was described as the most intelligent.